**Q: Why Claude for Biomni? What tipped the decision?**

Three factors decided it, according to Anthropic's case study on Biomni, the biomedical research agent built by Stanford researchers. The first was Claude's deep understanding of biology, which the case study says set it apart from competitors. The second was Claude's 200,000-token context window, meaning the amount of material the model can take in at once, which mattered given the scale of biomedical data. The third was scientific reasoning: synthesizing findings across disciplines, generating testable hypotheses and identifying patterns that human researchers might miss. The case study sums these up as knowledge, capacity and reasoning, and it describes the Claude model that the team evaluated without giving a version.